**My plan was to copy our old Anthropic keys into the new deployment on Google Cloud and expect the same workspaces to be there. What's wrong with it?**

The organization for Claude Models on Google Cloud (Anthropic managed) is new and separate, so it inherits none of that. Your existing Anthropic organization's API keys, workspaces, and Claude Console settings don't carry over, and neither does a zero data retention (ZDR) arrangement.

Rebuild each piece instead:

- **Access:** grant IAM roles on the Google Cloud project in place of creating API keys.
- **Workspaces:** recreate them in the new organization.
- **Claude Console settings:** configure them again.
- **ZDR:** if your old organization had an arrangement, request one for the new organization from your Anthropic account representative.